Turning effort down to save money can quietly break a two-model Claude design. A cheaper executor that had been asking its frontier advisor for help on most tasks may, at the lower setting, ask on almost none of them. The outcome is worse than a lost benefit, since the combined system then scores lower than the executor would with no advisor attached. The variable that collapses here is the consult rate, and the advisor pattern pays only while the executor keeps consulting.